# The `/hookify` Command

Hookify is a Claude Code plugin in Anthropic's GitHub repository anthropics/claude-plugins-official, and `/hookify` is its main command. The command creates hook rules, which are small markdown files that describe an unwanted behavior and the message to show when it occurs. It works from one of two inputs: explicit instructions from the user, or an analysis of the conversation. Its single argument is optional and names a specific behavior to address.

The command is defined in `plugins/hookify/commands/hookify.md`, whose frontmatter describes it and lists the tools it allows:

```markdown
---
description: Create hooks to prevent unwanted behaviors from conversation analysis or explicit instructions
argument-hint: Optional specific behavior to address
allowed-tools: ["Read", "Write", "AskUserQuestion", "Task", "Grep", "TodoWrite", "Skill"]
---
```

Before any other work, the command tells Claude to load the `hookify:writing-rules` skill with the Skill tool, so that it understands the format and syntax of rule files.

Four steps follow, in order:

1. **Gather behavior information**, from the argument or from the conversation.
2. **Present findings to the user**, who chooses what becomes a rule.
3. **Generate rule files** for the confirmed behaviors.
4. **Create the files and confirm** what was written.

A rule made this way needs no restart. The hookify hooks are already loaded, and they read new rule files on the next tool use, so a rule is active as soon as its file exists.